A newly hired security analyst is asked to tune the noise out of the company's automated code review. He does not know what kinds of adjustments teams usually make, and he wants a checklist before interviewing the engineers.

The Claude Code Security Reviewer Action accepts custom false positive filtering instructions, a text file of criteria for filtering out findings that are not real vulnerabilities. Its documentation lists four common customizations:

- Technology-specific exclusions remove findings that don't apply to the tech stack.
- Infrastructure assumptions document security controls at the infrastructure level.
- Compliance requirements adjust the criteria based on the organization's compliance needs.
- Development practices reflect the team's security practices and tooling.

The analyst can gather answers for each category, write them into a plain text file, and pass its path to the `false-positive-filtering-instructions` input.